`agent.tool_use`, `agent.mcp_tool_use`, and `agent.custom_tool_use` events in Claude Managed Agents (beta) record each call's permission check under any policy. The `evaluated_permission` field gives the outcome as `"allow"`, `"ask"`, or `"deny"`, and the `evaluation` object's `type` names the policy behind it. One exception applies on Amazon Bedrock: `agent.custom_tool_use` has `evaluated_permission` only if one of the agent's custom tools sets a `permission_policy`.

```json
{"evaluated_permission": "ask", "evaluation": {"type": "always_ask"}}
```